A newsroom tool generates picture descriptions for editors. Its developer is about to write a special parser, expecting that a request containing a photo comes back in some unusual shape, and also wants a feel for token use.

No special parser is needed. A Messages API request with an image returns a standard message, and Claude's description is in a content block of type `text`. In Python, given the `message` returned by `messages.create`:

```python
description = next(
    (block.text for block in message.content if block.type == "text"), None
)
```

Anthropic's example sent one image and the question "What is in the above image?" to `claude-opus-5-6`. The response's `usage` object showed `input_tokens` of 1030 and `output_tokens` of 350, and `stop_reason` was `end_turn`. Those numbers describe that single sunset illustration and reply, so the newsroom should read `usage` on its own responses to measure its photos.